**One result per call in a message**

On the Claude Messages API, a single message can't carry two results for the same tool call. The limit matters for async tools, which answer a slow call with `status: "running"` and send more results later. If Claude's response was empty, or `max_tokens` ended it partway through a tool call, the application might drop it. A new result then has to join the most recent `user` message, which still ends `messages`. Check what that message holds for the call: nothing, the first running result, or a progress update. This handling applies after any response left out of `messages`.